The Code with Claude Code of Conduct lists practical help that the conference team can give someone who reports a problem at the 2026 event. The team can assist the person in contacting venue security, local law enforcement or local support services. It can also provide an escort or other assistance so that the person feels safe for the remainder of the conference.